**A practice target that needs no account**

Before asking for credentials to her company's database, data analyst Amara wants proof that she can connect Claude Code to an outside service at all. She would like something to test against that involves no tokens or logins.

The Claude Code documentation MCP server suits this first test. MCP servers give Claude Code extra tools through the Model Context Protocol, and this one is hosted at `https://code.claude.com/docs/mcp`. It provides full-text search over the Claude Code docs and requires neither authentication nor special configuration. Amara runs two commands in her terminal:

```bash
claude mcp add --transport http claude-code-docs https://code.claude.com/docs/mcp
claude mcp list
```

The list should show `✔ Connected` for `claude-code-docs`. She can then start `claude` and ask it to use that server to look up what `MCP_TIMEOUT` does.